**`max_tokens` stop reason: recovering the rest of the text**

`max_tokens` as a `stop_reason` means a Claude Messages API response hit the request's output limit. The remainder can be requested with three messages, shown here in Python:

```python
messages = [
    {"role": "user", "content": prompt},
    {"role": "assistant", "content": full_response},
    {"role": "user", "content": "Please continue from where you left off."},
]
```

`full_response` is all text collected so far. The request repeats until a different stop reason arrives, within a cap such as 3 attempts at `max_tokens=4096` each. This method can lose text when a request enables Resumable Messages (beta), which should resume the turn instead.